A nonprofit grants manager, Hyun-woo, finds himself re-explaining his working habits whenever he asks Claude for a draft. He would like what Claude picks up about him to be saved, and he plans to build a profile of his writing style too.

The Productivity plugin ships with /memory-management, a two-tier memory system that lets Claude save what it learns about how a person works. In the "Write in my voice" workflow for Claude Cowork, it serves as the base: Hyun-woo adds the plugin, then builds his own skill on top of it. That skill, /my-voice, holds the profile of how he writes. The plugin supplies /memory-management, while /my-voice is his to create.

Should an admin manage plugins and Productivity not be available yet, he can skip it, because the workflow's starting prompt works without it.